**Credentials for the end-customer ZDR eligibility check**

The end-customer eligibility check for zero data retention (ZDR) on Claude Platform, which determines which of your customers qualify, uses one of two credential types depending on where the work runs. On your own machine, use CLI sign-in. For a workload, use a Workload Identity Federation token that carries the `workspace:developer` scope. In either case, the credential needs the developer role or higher.